**Only the session id travels after session start**

Once a session has begun, a scaffolded commerce agent's requests should identify it by session id and nothing else. A user, merchant, or operator must not be named in any request field, nor in any tool argument. The commerce-builder plugin states this as rule 10 of its commerce-trust-safety skill, and `/scaffold-commerce-agent` (anthropics/commerce-agents) checks it by grepping the shell code in its verify step. A project that gets both roles, shopping and merchant, goes through this and the other verification checks once per agent.